**What's the vault URL on Google Cloud (Anthropic managed)?**

*On AWS I sent my workspace ID as a header when fetching a Claude Managed Agents vault. Same approach on Google Cloud?*

Google Cloud (Anthropic managed) puts it in the URL. For the beta Retrieve a Vault call, the host is `claude.googleapis.com`, and the path carries your project, the `global` location and your workspace ID before `/invoke/v1/vaults/$VAULT_ID`:

```bash
curl https://claude.googleapis.com/v1/projects/$ANTHROPIC_GOOGLE_CLOUD_PROJECT/locations/global/workspaces/$ANTHROPIC_GOOGLE_CLOUD_WORKSPACE_ID/invoke/v1/vaults/$VAULT_ID \
    -H 'anthropic-version: 2026-10-21' \
    -H 'anthropic-beta: managed-agents-2026-04-01' \
    -H "Authorization: Bearer $(gcloud auth application-default print-access-token)"
```

Fill in `ANTHROPIC_GOOGLE_CLOUD_PROJECT`, `ANTHROPIC_GOOGLE_CLOUD_WORKSPACE_ID` and `VAULT_ID`. This example sends no `anthropic-workspace-id` header. The tail of the URL, `/v1/vaults/{vault_id}`, is the same path used on the direct Claude API.